**I'm new to this and a little nervous. If I have Claude look over a DocuSign contract with the Small Business plugin, is it supposed to edit it, push it along for signing, or make a new one?**

It is instructed to do none of those. The contract-review skill in Anthropic's Small Business plugin (anthropics/knowledge-work-plugins) is review-only in DocuSign, and its `docusign-fetch.md` reference gives Claude three prohibitions. Claude must never call `triggerWorkflow` or any action that moves the envelope forward in the signing process. It must never call `updateEnvelope` to modify the document. It must also never call `createEnvelope`. The DocuSign MCP tools the skill does use are `getEnvelopes`, to list envelopes awaiting signature, and `getEnvelope`, to get one envelope's details before downloading the document to read.